**Tuning clearing, compaction and memory together**

Tool-result clearing, compaction and the memory tool on the Claude API take some tuning before they split the work usefully. Clearing drops old tool outputs, compaction summarizes the conversation, and memory stores notes across sessions. Builders should plan to experiment with the configuration values against their own workload. In this Python clearing edit, whose numbers come from a demo run with the betas `context-management-2025-06-27` and `compact-2026-01-12` and are not production advice, `trigger`, `keep` and `clear_at_least` are the values to adjust:

```python
{
    "type": "clear_tool_uses_20250919",
    "trigger": {"type": "input_tokens", "value": 200_000},
    "keep": {"type": "tool_uses", "value": 6},
    "clear_at_least": {"type": "input_tokens", "value": 30_000},
    "exclude_tools": ["memory"],
}
```